`handle_tool()` is where custom tools execute in the "Ship Your First Managed Agent" workshop, and it runs on the local machine. The workshop's CLAUDE.md also covers multiagent sessions in Claude Managed Agents: when a sub-agent makes a custom tool call, that call arrives on the session stream with `session_thread_id` set, and it is answered like any other custom tool call.